# Writing the smallest correct update

An agent in Claude Managed Agents (beta) stores the block below, with dynamic workflows on and an advisor model that it can consult. Neither this type nor advisor models are available on Amazon Bedrock.

```json
{
  "multiagent": {
    "type": "multiagent_20261001",
    "workflows": {
      "type": "enabled",
      "predefined_agents": [{ "type": "agent", "id": "agent_01Lm4cV8yQ2tNs7XbKdR5h" }]
    },
    "advisor": { "type": "enabled", "model": "claude-opus-5-6" }
  }
}
```

While the type is unchanged, an update alters only what it sends. Each goal below starts from the stored block.

**Goal: swap the workflow agent.** The sent list overwrites the old one, and the advisor survives because it is not mentioned. All three objects state their `type`, as every object in an update must.

```json
{
  "multiagent": {
    "type": "multiagent_20261001",
    "workflows": {
      "type": "enabled",
      "predefined_agents": [{ "type": "agent", "id": "agent_01HqR2k7vXbZ9mNpL3wYcT" }]
    }
  }
}
```

**Goal: drop the advisor.** A `null` sends a setting and its whole contents back to defaults, ignoring stored values. The advisor's default is disabled.

```json
{ "multiagent": { "type": "multiagent_20261001", "advisor": null } }
```

**Goal: resend the advisor.** Writing `"advisor": {"type": "enabled"}` is incomplete, because an enabled advisor needs its `model` each time it is sent. It has no agent list to supply, so `type` and `model` are enough.

**Goal: turn workflows off now and on later.** Sending `workflows` as `{"type": "disabled"}` changes the setting's `type`, which replaces the stored setting instead of merging into it. Switching back to `enabled` is another replacement, and omitted fields take their defaults then. The update that re-enables workflows should therefore carry the `predefined_agents` list you want.